`export ANTHROPIC_API_KEY="sk-ant-..."` makes a Claude API key available to the shell session in which you type it. Replace the placeholder with the key you created:

```bash
export ANTHROPIC_API_KEY="sk-ant-..."
```

Neither the Anthropic SDK nor the `ant` CLI (the Claude API's command-line tool) needs to be told about the variable, since both read it automatically. The setting lasts for the current shell session only, and making it apply to every new shell is a separate step.